**Which Zoom Phone number endpoints have an unsuffixed scope**

Only two endpoints in the Phone Numbers group of Zoom Phone's granular OAuth scopes have three listed forms: one without a suffix, one with `:admin` and one with `:master`. They are the call that assigns a phone number to a user and the call that unassigns a phone number. The Zoom plugin in the anthropics/knowledge-work-plugins repository gives their scopes as `phone:write:user_number` for assigning and `phone:delete:user_number` for unassigning.

```
phone:delete:user_number
phone:delete:user_number:admin
phone:delete:user_number:master
```